After a backend release, the `log_catch` tool in a fishing-charter logbook app requires a new input for the species. Captains have chats open with Claude Haiku 5.5, and overwriting the schema in `tools` could invalidate their preserved thinking and bring a 400 error.

The Claude API lets you leave `tools` as it was sent and append the new definition. Put it in a `tool_addition` block of a system message, after the newest user message, and send the beta header `inline-tools-2026-09-15`:

```json
{
  "role": "system",
  "content": [
    {
      "type": "tool_addition",
      "tool": {
        "type": "tool_definition",
        "definition": {
          "name": "log_catch",
          "description": "Record a catch in the logbook.",
          "input_schema": {
            "type": "object",
            "properties": { "species": { "type": "string" } },
            "required": ["species"]
          }
        }
      }
    }
  ]
}
```

Keep that message in the history for the rest of the conversation. New conversations can use the updated `tools` directly.